Qualities of taste, such as how readable a diff is or how good a PR description is, escape programmatic checks, so an eval of a Claude API coding agent may hand them to a grading model. A careful owner then has to decide whether those scores deserve any belief. What makes that trust possible is one reported number: how closely the LLM judge agreed with labels that a person produced independently. That number comes from calibration against human labels.